Anthropic measured a version of the "Finishing work" text, a system prompt addition that urges Claude Fable 5.2 to keep going until the task is done, by replaying recorded sessions from an agentic coding product at `medium` effort. Sessions that closed with unfinished but continuable work fell to about half their earlier number. Output tokens went up by about 30 percent. The gain was uneven across ending types: most replies that asked permission or offered to continue disappeared, while replies that listed the remaining steps and then halted were not removed.